**A long session that missed a server's new tools**

A platform engineer adds a tool to her company's MCP (Model Context Protocol) server for ticketing, and she restarts a long-running TypeScript Agent SDK session just so the agent sees it.

The `RefreshMcpTools` tool re-queries the tool list of connected MCP servers and applies any changes. Naming a server in the optional `server` field refreshes only that one, and omitting the field refreshes all connected servers:

```json
{ "server": "ticketing" }
```

Although the types are exported, the tool isn't present automatically. Claude Code, which the SDK bundles, registers it only when `CLAUDE_CODE_ENABLE_REFRESH_MCP_TOOLS=1` is set in the SDK's `env` option, and only in sessions with at least one MCP server. It requires Claude Code v2.1.211 or later, which corresponds to Agent SDK v0.3.211 or later.